Halfway through adding Zoom meetings to a volunteer network's React Native app, Grace runs into questions that go beyond mobile code. She wants to know how tokens should be managed and how this feature fits with other Zoom products her team may adopt.

The `zoom-meeting-sdk-react-native` skill, from the partner-built Zoom plugin in Anthropic's repository anthropics/knowledge-work-plugins, names three related skills:

- `zoom-meeting-sdk` is the parent Meeting SDK hub.
- `zoom-oauth` covers auth flow and token management.
- `zoom-general` covers cross-product architecture decisions.

The React Native skill itself concentrates on embedding meetings in iOS/Android apps with `@zoom/meetingsdk-react-native`. Grace's token question belongs with `zoom-oauth`, and her question about combining Zoom products belongs with `zoom-general`. For the Meeting SDK as a whole, `zoom-meeting-sdk` is the hub above the React Native skill.